**What comes back after I deny a spend limit increase request?**

*"I'm new to this API and writing a parser for the deny response. Is it only a success flag, or is there more?"*

There is more. The Deny Spend Limit Increase Request endpoint in the Claude API's beta organization API responds with the whole request, as a `BetaSpendLimitIncreaseRequest` object. Its fields are:

- `type`, with the value `"spend_limit_increase_request"`
- `id`, the request's string ID
- `actor`, the person or entity that submitted the request
- `created_at`, a date-time string
- `period`
- `resolution`, `resolved_at` and `resolved_by`
- `spend_summary`
- `status`

Your parser should allow `null` for `resolution`, `resolved_at`, `resolved_by` and `spend_summary`.